A denylist is an `mcp_toolset` whose `configs` object switches off named tools while the rest of the server's tools stay on by default. It belongs to the MCP connector, the beta Messages API feature that links Claude to remote Model Context Protocol (MCP) servers.

```json
{
  "type": "mcp_toolset",
  "mcp_server_name": "google-calendar-mcp",
  "configs": {
    "delete_all_events": {"enabled": false},
    "share_calendar_publicly": {"enabled": false}
  }
}
```

Here only `delete_all_events` and `share_calendar_publicly` are disabled. Denylisting write or destructive tools is the recommended approach in two cases: building a read-only assistant, and wanting a human confirmation step ahead of state changes.